`pip index versions anthropic` lists the published releases of the `anthropic` Python SDK. The PyPI JSON endpoint is an alternative, with the versions appearing as the `releases` keys:

```bash
pip index versions anthropic
curl -s https://pypi.org/pypi/anthropic/json
```

Either command confirms that a 1.x release exists before a pin is written. The newest 1.x in the list is the target for an upgrade from 0.x.